**Safeguards on the Role dropdown**

The **Role** dropdown on the Claude for Government **Users** page refuses any change that would break one of these rules:

- Nobody can change their own role.
- An Owner may freely move people between User and Owner but may not grant or remove Primary Owner.
- The organization's only active Primary Owner cannot be demoted. A second person must be promoted to Primary Owner first, and then the original can be demoted.
- A deactivated user cannot become Primary Owner until they are reactivated.